**`onFailure` on a Claude Agent SDK hook matcher**

`onFailure` (spelled `on_failure` in Python) sets what happens when a hook callback fails, for example by throwing or returning invalid output. It accepts `"continue"` or `"block"` and defaults to `undefined`. With `"block"`, the action is blocked when the callback fails. Setting `"block"` requires TypeScript Agent SDK v0.3.317 or later, or Python Agent SDK v0.2.177 or later. Not every event always blocks: `Stop`, `SubagentStop`, `TaskCompleted` and `TeammateIdle` ignore the option.

```python
HookMatcher(matcher="Bash", hooks=[check_policy], on_failure="block")
```

`check_policy` stands for a guard callback you write.